Editing a Claude-powered app's content is the wrong response when its eval answer did what the prompt requested and lost points because the rubric rewards something else. The same applies when a reader judges the output correct and the grader still marks it wrong. In both situations the scoring is at fault, so the fix is to correct the grader and re-score all variants from the outputs already saved. `/claude-api hillclimb`, the workflow for improving an app against a fixed eval, calls this root cause grader disagreement.